Proof of account ownership comes before anything else when a company applies to offer Enterprise Frontier Safeguards (EFS) to its end customers on Amazon Bedrock. AWS supplies that proof, vouching to Anthropic that the AWS account is the applicant's. For AWS to do so, the applicant enables outbound identity federation in the account, which is done from the AWS CLI with an IAM command:

```bash
aws iam enable-outbound-web-identity-federation
```